**Candor in drafting: how the brief-section-drafter skill handles bad news**

The brief-section-drafter skill belongs to the litigation-legal plugin in Anthropic's claude-for-legal GitHub repository. It produces first drafts of brief sections for a lawyer to edit, and several of its instructions concern what Claude should do when a draft contains a problem the lawyer would rather not have.

The first case is a weak argument, meaning one where the authority cuts the other way, the facts do not support it, or the inference is a stretch. The skill tells Claude not to present such a point as solid and to flag it in this form:

> "This point is weak — [authority] cuts the other way. Consider whether to press it (here's how you'd frame it), concede and pivot to [stronger point], or drop it. `[review — strategic call]`."

The skill's stated reason is that an unflagged weak argument erodes the lawyer's credibility with the tribunal and creates a candor problem under MR 3.1, which requires a lawyer to have a basis in law and fact. In its words, the draft "should make the lawyer smarter, not confident about a bad position."

A second case arises before writing begins. If the planned brief section would contradict the case theory, Claude is told to stop and flag the conflict instead of papering over it, because either the theory or the approach to that part of the brief is wrong.

The third case comes during cite-checking. When the text behind a citation is unavailable, the required report is "could not check," never "confirmed." The skill holds that a false positive, saying "this cite is fine" about material that could not be read, is worse than admitting the citation went unchecked.